**How to connect Claude to your Identity Provider and then require SSO**

Single sign-on (SSO) is available for Claude Team plans, Enterprise plans and Claude Console organizations. An Owner or Primary Owner sets it up on Team and Enterprise plans, and an Admin does so in Console. You need a verified company domain and access to your Identity Provider (IdP), the service your company uses to log in to third-party applications.

1. Open **Organization and access** in Claude (claude.ai/admin-settings/organization) or **Identity and access** in Console (platform.claude.com/settings/identity). The Console page appears only if you have worked with Sales to enable SSO or completed a merge proposal.
2. Find the **Authentication** section and click "Setup SSO," or "Manage SSO" if that label is shown.
3. Work through the setup guide for your IdP. WorkOS, Anthropic's provider for SSO setup, hosts guides in its integration docs for Okta SAML, Entra ID SAML (formerly Azure AD), Google SAML, OneLogin SAML, JumpCloud SAML and Duo SAML.
4. Run Test Single Sign-on when prompted at the end. The test confirms that there are no errors and that the configuration succeeded.
5. Return to the **Organization and access** page for the remaining options.

Making SSO mandatory is a separate choice. Two toggles in the **Authentication** section of **Organization and access** control it: **Require SSO for Console** and **Require SSO for Claude**. You can turn on either one or both.

Check your IdP assignments before flipping a toggle. Enforcement can leave people unable to log in if they are not correctly assigned to the Anthropic app in the IdP.